"If I turn on 14-day cleanup today, we get two weeks to warn users, right?" asks the developer of a genealogy-research assistant. Many of its agent sessions have sat untouched for a month.

No grace period exists. In self-hosted Claude Managed Agents on Kubernetes, `dispatcher.retentionDays` in `cma-values.yaml` lets the dispatcher delete a session's `/workspace` volume after its sandbox has been stopped that many days. The count includes days from before the value was set. Month-old sessions are already past 14, and deletion can begin within about 5 minutes of applying the change.

The opposite assumption is unsafe too. Passing the limit doesn't promise removal, because the dispatcher can hold a volume longer. When one particular session's files must go, archive that session after its turn ends. The dispatcher then usually deletes the volume within about 5 minutes.